**Q: Which fields shape what a self-hosted Claude Managed Agents server asks of a model on each call, as opposed to what the model supports?**

Three fields in the model's `models.settings` entry do that. `thinking` is the thinking mode that the server requests, either `enabled` or `adaptive`. `thinking_budget` is the budget, in tokens, that the server sends with `thinking: enabled`. `max_tokens` is the `max_tokens` value of each model call, and it can't exceed the model's output limit.

```yaml
models:
  settings:
    acme-sonnet:
      fast_supported: false
      thinking: enabled
      thinking_budget: 8000
      max_tokens: 32000
```

The numbers here are examples. For a model that you add, `max_tokens` defaults to `64000`, unless its ID is a known model's ID followed by a hyphen and more text. These fields live only in the settings file.